Lifecycle hooks on a self-hosted Claude Code runner can end up running code that a session chose. If a session names a credential helper or a filter driver in git config, a hook that uses git can run that helper or driver. For this reason, treat any credential that your hook gives git as a credential that a session can obtain. This holds on runners behind the self-hosted Agent Proxy (public beta) too, since the proxy doesn't close this path.